A developer building a homework helper in Python asks Claude a math question and gets back a reply with no final answer in it. She assumes the request failed.

It did not fail. The Claude Cookbook recipe "Using the Wolfram Alpha LLM API as a tool with Claude" (published April 3, 2024) uses the Anthropic Python SDK and sets `MODEL_NAME = "claude-haiku-5-5"`. In its example output, each Wolfram Alpha question takes two Claude responses:

1. The initial response has stop reason `tool_use` and requests the `wolfram_alpha` tool, a function that her own code defines for querying Wolfram Alpha.
2. The response after the tool result has stop reason `end_turn` and contains the final text answer.

Between the two, her code runs the requested query and hands the result to Claude. For "Calculate the square root of 1764.", only the second response said "So the square root of 1764 is 42."